**Nothing in `components`, yet `privileged`**

A reviewer sees a plugin version with an empty `components` list and `reach: privileged` in the Claude Enterprise Plugins API. The two agree, because `components` skips monitors, LSP (Language Server Protocol) servers, workflows and app settings, while `reach` counts them. An empty list can even accompany `remote`. For a non-`remote` version, the cause can be a single file: a background command that keeps running during a session (`monitors/monitors.json`), a language server (`.lsp.json` at the plugin root), or a script Claude Code can run (any file in a root `workflows/` folder).